# How to List Service Accounts with the Anthropic Terraform Provider

These steps use `anthropic_service_accounts`, a data source in Anthropic's Terraform provider (public beta), to read service accounts into a Terraform configuration.

**1. Point Terraform at the official provider.** Use `source = "anthropics/anthropic"` and run `terraform init`, which installs the provider from the Terraform Registry. Anthropic warns that a provider runs with access to your Anthropic credentials, and one installed from any other address could read them.

**2. Declare the data source.** Nothing in its schema is required, so the simplest form has no arguments:

```hcl
data "anthropic_service_accounts" "current" {}
```

Written this way, the block relies on the defaults of its two optional arguments. Archived resources are left out, because `include_archived` defaults to false. There is no cap on the count, because an unset `max_items` means all items are fetched.

**3. Bring in archived accounts if you need them.** The `include_archived` argument is a Boolean. Set it to true to include archived resources.

**4. Cap the result if you want a limit.** The `max_items` argument is a Number giving the maximum number of items to fetch. A value of 0 does not mean "fetch nothing": like leaving the argument unset, it fetches every item.

```hcl
data "anthropic_service_accounts" "with_archived" {
  include_archived = true
  max_items        = 25
}
```

**5. Read the results.** The service accounts arrive in `items`, a read-only list attribute:

```hcl
output "service_accounts" {
  value = data.anthropic_service_accounts.with_archived.items
}
```

This output holds at most 25 entries, and archived service accounts may be among them.